**What outlasts an archived workspace and a deleted profile**

A platform can archive a customer's workspace and delete the user profile, and one item still remains beyond its power to remove: the record that Anthropic holds of that customer's encryption key. The key is optional, which leaves a platform free to create the workspace without one. What makes the record undeletable is the key attach, a permanent step for customer-linked workspaces in Enterprise Frontier Safeguards (EFS) on Claude Platform.